**Order of setup when a Ruby app traces Claude API calls**

An early Claude API request, such as one made while a Ruby application starts up, should appear in an OpenTelemetry trace like any later request. The rule for the Anthropic Ruby SDK is that registration of the tracer provider precedes the first call meant to be traced. In practice, the startup code puts registration first, builds a plain client second and sends requests third. Registration is the job of the `OpenTelemetry::SDK.configure do |config| ... end` block.

```ruby
OpenTelemetry::SDK.configure do |config|
  config.add_span_processor(
    OpenTelemetry::SDK::Trace::Export::SimpleSpanProcessor.new(
      OpenTelemetry::SDK::Trace::Export::ConsoleSpanExporter.new
    )
  )
end

client = Anthropic::Client.new

message = client.messages.create(
  model: "claude-opus-5-6",
  max_tokens: 1024,
  messages: [{role: "user", content: "Hello, Claude"}]
)
```